**Lesson 20: "Write with AI, and stay accountable for what you send"**

"Write with AI, and stay accountable for what you send" is lesson 20 of AI Fluency for Scientists (beta) on Claude Academy, and it takes 7 minutes. The lesson teaches that AI can help you communicate, but that you are still responsible for anything you send. It adds a guideline about effort: you should not expect someone to put more time into reading something than you put into writing it.